**Unproven is not the same as ineffective**

A latency change to a Claude API workload may help slightly and still be invisible, because timings move even when nothing was edited. To learn how much they move, the current configuration goes through the eval two times, and the distance between the two results is taken as noise. A before-and-after difference lying within that distance supports neither a claim of improvement nor a claim that nothing happened. The correct report for it is "can't tell".